**Q: Just checking: the limit and the spend in an `anthropic_effective_spend_limits` row are both in the same currency, the one we're billed in?**

That's right. In the Anthropic Terraform provider's `anthropic_effective_spend_limits` data source, `items.currency` is a string holding the ISO 4217 code of the organization's billing currency. It serves as the unit for both `amount`, the effective limit, and `period_to_date_spend`, the member's spend so far in the current period. Both figures are decimal strings in the minor unit of that currency, which means cents when `currency` is USD.